Since AI can help with almost any part of a scientist's work, it pays to think alone first about where it would be most useful. One exercise does this with three headings, answered before Claude is opened: what takes too long, what you would do with more time, and what stays yours for reasons of judgment or skill. The exercise takes 5 minutes and is the lesson "Come up with starting use cases for AI" in AI Fluency for Scientists (beta) on Claude Academy.